Following the vendor's manual line by line, a freelance developer built a shipping-label connection for a client, and it passed every check on his laptop. Once it went live, things started failing in ways the manual never mentioned.

Anthropic's article "How to integrate APIs seamlessly" (October 27, 2025) explains the gap. Integration work typically begins with optimistic assumptions drawn from documentation: the developer implements authentication, handles successful responses and processes expected payloads. According to the article, that approach works for simple integrations with forgiving APIs. Production, however, reveals undocumented behaviors. The article lists three: rate limits that vary by endpoint, authentication headers that expire mid-request, and webhook retries that arrive out of order. A webhook is a call the vendor sends to the developer's system. The article notes that users are already experiencing failures by the time these patterns are discovered.